**How to build the agent page for the Zoom Cobrowse SDK**

The Zoom Cobrowse SDK lets a support agent see a customer's web page. The zoom-cobrowse-sdk skill, part of the partner-built Zoom plugin in the GitHub repository anthropics/knowledge-work-plugins, shows the agent side as an iframe that loads the Zoom agent portal.

**1. Add the iframe.**

```html
<iframe
  id="agent-iframe"
  width="1024"
  height="768"
  allow="autoplay *; camera *; microphone *; display-capture *; geolocation *;"
></iframe>
```

**2. Request an agent token and load the portal.** The page POSTs to your own token service with `role: 2`, which identifies an agent, plus `userId` and `userName`.

```javascript
const response = await fetch("https://YOUR_TOKEN_SERVICE_BASE_URL", {
  method: "POST",
  headers: { "Content-Type": "application/json" },
  body: JSON.stringify({
    role: 2,
    userId: "agent_" + Date.now(),
    userName: "Support Agent"
  })
});
const { token } = await response.json();

const iframe = document.getElementById("agent-iframe");
iframe.src = `https://us01-zcb.zoom.us/sdkapi/zcb/frame-templates/desk?access_token=${token}`;
```

The token is a JWT, and the page fetches it instead of signing it. The skill marks this point as critical: the SDK Secret is for signing JWTs on the server and must never be exposed, yet developers often embed it in frontend code by accident. The SDK Key is different and is safe to expose, since it is embedded in the CDN URL.

**3. Join a session.** With the portal loaded, the agent types in the customer's 6-digit PIN, and the `session_joined` event fires on connection. From then on the agent views the customer's browser and can use annotations, remote assist and zoom.

**4. Leave.** Clicking the "Leave Cobrowse" button takes the agent out of the session.